No error appears, and no status text appears either. A podcast editing tool asks Claude to outline an episode from its transcript, and the developer expected short lines describing Claude's current step. The backend, however, waits for the whole response in one non-streaming call.

Those lines are thinking titles, a beta feature of the Messages API for Claude 4 and later models. Getting them takes three things:

1. Stream the request.
2. Set `thinking.display` to `"titles"`.
3. Send the `thinking-display-titles-2026-12-01` beta.

The podcast tool did the last two and skipped the first. When a request can't get titles, such as when it doesn't stream, the API treats `"titles"` as `"omitted"`. Leaving out the beta header behaves differently and returns a 400 error. Moving the call to a streaming one, such as `client.beta.messages.stream` in the Python SDK, supplies the missing piece.